Priya maintains a payments service and wants Claude Code to handle database migrations the way her team does. She has a set of written steps and a few supporting files, but they sit in a wiki that Claude never sees, so the results are hit and miss.

What she needs is a Claude Code skill. A skill is a folder of instructions and resources that Claude Code can discover and use to carry out a task more accurately. The core of each skill is a file called `SKILL.md`, and its frontmatter, the metadata block at the top of the file, contains a name and a description. Priya makes a folder for her migration skill, writes `SKILL.md` with those two fields and her steps, and keeps the related resources in that same folder.